Three amounts make up the credit side of a standard payroll journal entry: employee withholding, the employer share of taxes, and the net pay that was actually disbursed. The withholding goes to a payroll liabilities account for taxes withheld, the employer share goes to a payroll liabilities account for employer taxes, and the net pay goes to cash. That breakdown is given in the Books Sync reference of the payroll-prep skill, which belongs to Anthropic's small-business plugin.